# How to remove a departing developer from console-managed Claude Code

Use this procedure when your organization manages Claude Code from the Enterprise Admin Console and a developer leaves. Follow the three steps in this order.

**1. Cut off the provider or gateway.** Access there is separate from organization membership, so removing the person from the organization leaves it intact. Remove the access, and also take the action that matches how the developer signs in:

| Sign-in method | Action |
|---|---|
| Gateway or Amazon Bedrock proxy, through an identity provider | Revoke their sessions at the identity provider |
| In-app Google sign-in | Remove their Google account's access to your project |
| In-app Workforce Identity sign-in | Revoke their sessions at your identity provider |
| In-app Entra ID sign-in | Revoke their sessions in Microsoft Entra ID |

A token that Claude Code already holds can remain in use until it expires. This is true for a gateway, an Amazon Bedrock proxy, and in-app Workforce Identity or Entra ID sign-in.

**2. Ask the developer to sign out.** They run this in their terminal:

```bash
claude auth logout
```

The command deletes the stored copy of your console settings. Tell the developer that it also signs them out of all accounts and removes their saved MCP server logins and plugin secrets. If they can't run it, continue to step 3.

**3. Remove the developer from the organization.** Anthropic revokes their sign-in, and new sessions no longer use your connection, the provider or gateway on your **Connection** page. A session that was already open can go on using it until the developer exits. If step 2 was skipped, Claude Code won't start on their computer until they run `claude auth logout` or sign in to their own account.